**Q: So Claude Code told one of my people that our organization "has disabled Claude subscription access for Claude Code". I'm the admin, I've clicked around, and I honestly can't find anything to switch on. What now, and can she work in the meantime?**

An admin who sees no option to enable access should contact Anthropic support at support.claude.com. For the affected user there are two ways forward. One is the request she already made, asking the admin to enable Claude Code access for the organization. The other is authenticating with a Console API key instead of her subscription. She can't restore subscription access herself through local settings, environment variables, or CLI flags.